**I've been hunting for a public download link for self-hosted Claude Managed Agents and coming up empty. What am I missing?**

The download is something you request. To get access to self-hosted Claude Managed Agents, the option where you host the service and the sandboxes on your own infrastructure, contact your Anthropic account team. You may not need a new request if you belong to a Claude Console organization that already has access. In that case, sign in to the Claude Console at https://platform.claude.com, switch to that organization, and reload the documentation page for self-hosted Claude Managed Agents. With access in place, the next steps are to start a server and run a first session.